**Question:** I'm new to the Valuecase App. Before Claude touches anything, I'd like it to see how one of our sales rooms is put together. Are there tools for simply reading that?

**Answer:** There are. The Valuecase App's Claude marketplace listing includes six tools for retrieving a space's structure and details, a space being a digital sales room or onboarding space in your Valuecase workspace:

```
get_space_summary
get_space_content_tree
get_content_outline
get_block
get_block_types
get_visibility_options
```

As the names indicate, the first three return a summary, a content tree, and a content outline. `get_block` and `get_block_types` concern blocks, and `get_visibility_options` concerns visibility options.